A contractor named Tobias has just added S256 PKCE (RFC 7636) support to a freight broker's authorization server, the service that signs users in to the broker's remote MCP server for Claude. The code works, and he is about to close the ticket when a colleague asks how a client could know about the support before it tries to sign anyone in.

The answer lies in the authorization server's metadata. The MCP authorization spec requires the server to advertise its support there, so that spec-compliant clients can verify it before starting the flow:

```json
"code_challenge_methods_supported": ["S256"]
```

Tobias adds that entry to the metadata document. Both pieces are needed: Claude sends a `code_challenge` with `code_challenge_method=S256` on every authorization request, so the server must actually support the method, and the spec requires the metadata entry announcing it.